**Planning note: adding a second platform for a Claude Fable 5.1 agent**

*Situation.* A data-pipeline agent runs on the Claude API with Claude Managed Agents and Claude Fable 5.1. Its sessions use async tools, the beta feature that lets the agent respond to messages and do other work while slow tool calls run. The team wants to offer the same agent on a second platform, either Claude Models on Google Cloud (Anthropic managed) or Claude Platform on AWS.

*Does the model carry over?* Yes, to either one. Claude Fable 5.1 supports async tools on the Claude API, Claude Models on Google Cloud (Anthropic managed), and Claude Platform on AWS. The same is true of Claude Fable 5.2 and Claude Fable 5, so a move within the Fable family stays possible on all three.

*How do the candidates differ in model choice?* Claude Models on Google Cloud (Anthropic managed) matches the Claude API exactly, with the same 14 models for async tools. Claude Platform on AWS lists 11. The three missing from the AWS list are Claude Mythos 5.2, Claude Mythos 5.1, and Claude Mythos 5. The gap affects this project only if the agent later switches to a Mythos model.

*Which data terms go in the project record?* The terms for async tools apply to `/v1/agents`, `/v1/sessions`, and `/v1/environments`. The feature has no HIPAA eligibility. It is also not eligible for zero data retention (ZDR), and self-hosted Managed Agents under Legacy ZDR is the sole exception to that.

*Outcome.* Both platforms can run the agent on Claude Fable 5.1. The Google Cloud option additionally keeps the three Mythos models available for async tools.